**What exactly do I give up by running self-hosted Claude Managed Agents sandboxes under `runc`?**

Isolation. Each session gets a sandbox pod where a worker runs the agent's shell and file tools, and under `runc` those sandboxes share the kernel of the node they run on. That isolates them less than gVisor or Kata does.

The option exists as a fallback for nodes that can't run gVisor or Kata. It applies to Amazon EKS, Azure Kubernetes Service, and generic clusters (`platform` set to `eks`, `aks`, or `generic` in `cma-values.yaml`). These clusters need the upstream Agent Sandbox controller with its extensions and a network plugin that enforces NetworkPolicy.